`narrative.md` is the model-authored running executive summary of an eval hill-climbing loop, rewritten after every round of changing and rescoring a Claude-powered app. It lives at the top level of `.claude/hillclimb/<flow>/` with two neighbors. `metrics.md` is a free-text markdown rubric explaining what each metric means, which the report's full viewer renders. `_state.json` carries the loop state and the report config.

```
.claude/hillclimb/<flow>/
  _state.json
  metrics.md
  narrative.md
```